attribution-executive-readout is a skill in the Claude marketplace plugin Attribution PPC & Organic - Automations.app, to be used when an attribution executive summary is the primary task. It follows a set order: first it describes what changed in independently deduplicated business outcomes. Source-attributed credit is shown separately. The skill is read-only, as are all 16 skills in the plugin.